A tutoring service lets students submit snapshots of their math worksheets. The team is moving from the Claude API to Claude Models on Google Cloud (Google managed). Today each request carries several worksheet pages as links to hosted images.

Vision, Claude's image input, is available on the Google managed offering through the Messages API with all models, so the feature survives the move. Two things change. Only base64 image sources are accepted, which rules out URLs and Files API `file_id` references. The request size limit is also lower than the Claude API's.

The service should retrieve each page, encode it as base64 and embed it in an `image` content block. Since the encoded data sits inside the request body, a submission with many pages may need pre-resizing or splitting across requests to fit the smaller limit.